# Reading Breakout Room State with the Data Role in the Zoom Windows Meeting SDK

The Zoom Windows Meeting SDK divides breakout room (BO) features among five roles. The Data role, exposed through the `IBOData` interface, is the one that reads room information, assignments and names. The breakout rooms example in the meeting-sdk skill of the Zoom plugin for Claude (repository `anthropics/knowledge-work-plugins`) shows how to use it.

**Rooms.** Listing rooms takes two calls. `data->GetBOMeetingIDList()` returns an `IList<const zchar_t*>*` of room IDs, and `data->GetBOMeetingByID(roomId)` turns each ID into an `IBOMeeting*`. The example reads a null ID list as "no breakout rooms" and checks each room pointer for null before touching it.

**People in a room.** An `IBOMeeting` reports its own name through `GetBOName()` and its members' user IDs through `GetBOUserList()`. `GetBOUserStatus(userId)` on the room returns a `BO_USER_STATUS` for one member. A member's name is obtained from the Data interface, with `IBOData::GetBOUserName(userId)`.

**People outside any room.** `GetUnassignedUserList()` on `IBOData` returns the IDs of users who have no breakout room. In the example, either a null list or a `GetCount()` of 0 means nobody is unassigned. `IsBOUserMyself(userId)` identifies the current user's own ID.

**Changes.** An app that wants to hear about updates implements `IBODataEvent` and registers it on the `IBOData` object:

```cpp
data->SetEvent(new BODataEventListener());
```

Three callbacks are available. `onBOInfoUpdated(const zchar_t* strBOID)` reports a change to one room's info, `OnBOListInfoUpdated()` reports a change to the room list, and `onUnAssignedUserUpdated()` reports a change to the unassigned user list. The second name begins with a capital O, unlike the other two.